`dart-generate-test-mocks` is a skill in the Dart and Flutter plugin for Claude that defines and generates mock objects, which are test stand-ins for external dependencies. It does this using `package:mockito` and `build_runner`. The skill is meant for unit testing classes that depend on complex external services like APIs or databases.